What looks like a missing file is not always one. In the Claude Managed Agents beta (header `managed-agents-2026-04-01`), code in a `limited` sandbox that uploads or downloads a file through the Claude API may receive a 404 whose text gives no reason. Ownership of the API key is the thing to verify. A key owned by another organization means the file request should be made from outside the sandbox.